A change board at an insurance company won't roll out settings that are still labeled experimental. The desktop administrator has been holding back remote-server access and artifact controls in Claude Desktop for that reason.

Claude Desktop v19.28495.1 (2026-12-15, also covering 19.28495.0) took twelve managed settings out of beta.

The first group was `sshHostAllowlist`, `sshConfigs`, `sshClientPath`, `sshTransport`, `sshHostSandboxUnavailable`, `remoteFileDownloads`, and `sshHostProgramsPreinstalled`.

The artifact group was `artifactsEnabled`, `artifactsDesignEnabled`, `artifactsSlidesEnabled`, `artifactsDesignSystemsEnabled`, and `artifactsDesignSystemPlugins`.

Defaults stayed unchanged for all twelve, so leaving beta didn't alter the value of any key left unset. The administrator can bring these to the board as non-beta settings. The setting `usageTags` wasn't among them and was still marked beta in that release.